Before duplicates are removed from Google Drive, it helps to have a plan from Claude that you can read through and only then approve. For people whose Claude in Chrome extension still has the classic side panel, that means avoiding "Act without asking" for this kind of work and selecting the setting named "Ask before acting".